A legal team that gets excited about AI stops blocking wider adoption, and colleagues in other teams who watch it realize that they can do the same. That argument accompanied a stated goal: changing Anthropic's legal team from "the department of no" into cross-functional thought partners through its use of Claude. Both the goal and the argument come from Mark Pike, Anthropic's Associate General Counsel, speaking in an article the company published in December 2025.